**Q: For threaded comments I want `replies` to point back at the whole schema with `"$ref": "#"`. The Claude API took the request on Claude Haiku 5.5. Safe to ship?**

No. `"$ref": "#"` is a reference to the root schema, and a property like this is a trap on Claude Haiku 5.5:

```json
{ "replies": { "type": "array", "items": { "$ref": "#" } } }
```

For structured outputs on Claude Mythos Preview and models numbered 5.5 or lower, the API accepts a root reference placed outside `$defs` and `definitions`. Claude, however, can't nest a value at that spot. The output holds an empty or invalid value there, and no error is raised. A successful request therefore doesn't show that the nested replies were produced, so inspect the output itself.